# How to handle meeting state with the Zoom Meeting SDK React Native wrapper

This guide follows the native bridge notes in the Zoom plugin, a partner-built Claude plugin published in the anthropics/knowledge-work-plugins repository on GitHub. The notes cover the Android and iOS bridges, which are the native layers that connect the React Native wrapper to the Zoom Meeting SDK.

**1. Treat the wrapper as a set of commands.** The plugin says the wrapper currently behaves as a command-based API with limited cross-platform event exposure. The app issues a command such as `joinMeeting` or `startMeeting` and receives a result, and only a limited set of events is exposed across platforms.

**2. Read the result code on Android.** When the app calls `joinMeeting` or `startMeeting`, the Android bridge resolves a numeric result code. That number is the command result available to app logic.

**3. Handle both promise outcomes on iOS.** The iOS bridge forwards the same two commands to native meeting service methods and then resolves or rejects a promise. App code should expect either outcome.

**4. Do not plan around Android bridge events for now.** Lifecycle hooks are exposed by the Android bridge, but its event emitter list is currently empty. The hooks and the emitter list are separate things, and only the first is present at this point.

**5. Keep state at the app level.** The plugin's recommendation reads: "Build app-level state handling around command results and native UI transitions." The two inputs it names are what `joinMeeting` and `startMeeting` return and the transitions of the native UI.